A student building a ticket-sorting bot for a class project needs the smallest working example of a tool loop whose history shrinks on its own.

The Anthropic Python SDK's tool runner with context compaction provides it. Compaction replaces the conversation with a summary once a token threshold is exceeded. The setup calls for Python 3.11 or higher, SDK version 0.74.1 or later, and an Anthropic API key. With `client`, `MODEL`, `tools` and `messages` already defined, the pattern from a Claude Cookbook tutorial of November 24, 2025 is:

```python
runner = client.beta.messages.tool_runner(
    model=MODEL,
    max_tokens=4096,
    tools=tools,
    messages=messages,
    compaction_control={
        "enabled": True,
        "context_token_threshold": 5000,
    },
)

for message in runner:
    print(message.usage.input_tokens, message.usage.output_tokens)
```

The `for` loop steps through the turns, and each `message` reports its token usage. On Opus 4.6, server-side compaction is recommended instead.